Access Transparency, which records Anthropic personnel access to covered data, turns on one workspace at a time. On Claude Platform or Claude Models on Google Cloud (Anthropic managed), three actions trigger it for a workspace: turning on Enterprise Frontier Safeguards (EFS, in beta), attaching a customer-managed key, or turning off Anthropic Human Review. Claude Platform on AWS has two triggers, namely turning on EFS for the workspace or attaching a customer-managed key to it.